# Design note: a per-user dashboard on Claude for M365 spans

**Goal.** Group the OpenTelemetry spans that the Claude for M365 add-in sends to our collector by app, session, and user.

**Filter fields.** `agent.query`, `agent.stream`, `agent.tool_execution`, and `agent.compaction` all carry `agent.surface`, `agent.vendor`, and `session.id`, so each panel can filter its span type alone. With a Claude account or Claude for Government sign-in, the same four add `user.email`, `user.bucket`, `user.account_uuid`, and `organization.id`.

**Gap: model calls made by tools.** `agent.subagent_stream` carries none of those fields, so a direct filter on `session.id` misses it. The dashboard reaches it through its parent, which is usually the `agent.tool_execution` span of the requesting tool. For a PowerPoint slide worker, that parent is the `delegate_slides` span. A slide worker's tool calls are children of that same `delegate_slides` tool-execution span.

**Field availability.** Span attributes have three marks, and each affects the design.

| Mark | Meaning |
| - | - |
| *content* | The attribute carries user-generated data |
| *Claude sign-in only* | Sent only with a Claude account or Claude for Government sign-in |
| *managed settings document only* | Sent only to a collector delivered by an administrator-managed settings document, and only if the administrator selected the attribute's category |

The middle mark has two exceptions. Members who sign in through the Enterprise Admin Console also get `user.email`, `user.bucket`, and `user.account_uuid`, but nothing else with that mark, so `organization.id` is unavailable for them. Claude for Government sign-ins never get `org.rate_limit_tier`.

**Decision.** Group users by `user.account_uuid`, which Claude account, Claude for Government, and Enterprise Admin Console sign-ins all provide. Treat `org.rate_limit_tier` and managed-settings attributes as optional columns.